A greenhouse-automation company has a dozen background programs that call Claude to write daily crop reports, with no human involved. The platform engineer wants each program's identity, and the setup for which outside identity systems are accepted, defined in scripts that can be reviewed and rerun.

On Claude Platform this is the job of the WIF Admin API. It manages three kinds of object: service accounts, federation issuers and federation rules. The engineer's list lines up with them. Identities for the background programs fall under service account management, while the arrangements with outside identity systems fall under federation issuers and federation rules.

It is grouped with the Admin API's organization management features and has its own page. Management of service accounts, federation issuers and federation rules is documented at `https://platform.claude.com/docs/en/manage-claude/wif-admin-api.md`.